`async_mcp_tool()` is the Anthropic Python SDK's client-side MCP helper for turning an MCP server's tool into a runnable tool that a Claude Managed Agents (beta) self-hosted sandbox worker accepts. TypeScript has `mcpTools()` and Go has `mcp.NewBetaTools()`. These helpers keep the server's names and descriptions, and most schemas pass through unchanged. Where a declaration breaks a Managed Agents API rule for custom tools, you rename, trim, or inline it yourself.

```python
from anthropic.lib.tools.mcp import async_mcp_tool

listed = await mcp_session.list_tools()
mcp_tools = [async_mcp_tool(tool, mcp_session) for tool in listed.tools]
```